# Decision guide: which Claude identity article fits your question?

Questions about single sign-on (SSO), provisioning, and directory sync for a Claude team are answered in the Claude Help Center collection "Identity management (SSO, JIT, SCIM)", where JIT and SCIM are the two provisioning options. With 15 articles to choose from, it helps to start from the situation you are in.

**You are moving from one Identity Provider (IdP) to another.** Read "Switch to a different Identity Provider (IdP)". Changing providers is a topic with its own article, listed directly in the collection.

**You run an Enterprise organization and want to understand SCIM sync.** Read "How SCIM sync works for Enterprise organizations". The title scopes the explanation to Enterprise organizations, so read it with that condition in mind.

**You want configuration guidance for your particular provider.** Open the sub-collection "Setup by identity provider", which has 5 articles.

**Something is going wrong with your particular provider.** Open the sub-collection "Troubleshooting by identity provider", which also has 5 articles.

Two questions sort these cases. First, is your question tied to one provider? If so, go to a sub-collection, and choose between them by whether you are setting up or fixing a problem. Second, if the question is general, is it about replacing your IdP or about how SCIM sync behaves in an Enterprise organization? Each of those has a dedicated article at the top level of the collection.